Priya manages desktops for an engineering consultancy that runs Claude Desktop on 3P. The team's plugins live on an internal git server, and she is about to add that server to `allowedEgressHosts` because she assumes the sandbox VM does the downloading.

She can leave that list alone. The plugins belong in a plugin marketplace, a `marketplace.json` catalog of Claude plugins, and Claude Desktop on 3P fetches the marketplaces listed in `allowedPluginMarketplaces` on the host operating system, outside the sandbox VM. The marketplace's host therefore needs no entry in `allowedEgressHosts`. What Priya does have to check is that each device can reach the git server.

The credential for the marketplace follows the same boundary. Claude Desktop uses it only for this fetch, never passes it into the VM, and never exposes it to the model.